**Q: Why 6667 microseconds? Seems like an odd sleep value in the Zoom virtual mic example.**

It is the playing time of one chunk. The virtual microphone example in the Zoom plugin's Windows Meeting SDK skill (anthropics/knowledge-work-plugins) sends audio at a 48000 Hz sample rate in 640-byte chunks. Each 16-bit sample takes 2 bytes, so 640 bytes / 2 / 48000 Hz comes to about 6.67 ms, and the loop sleeps that long between chunks:

```cpp
const int sampleRate = 48000;  // 48kHz
const size_t chunkSize = 640;  // Send in 640-byte chunks
```

```cpp
// 640 bytes / 2 (16-bit) / 48000 Hz = ~6.67ms
std::this_thread::sleep_for(std::chrono::microseconds(6667));
```

The timing is based on the sample rate and chunk size, and the audio parameters must match the WAV file being played.